**Getting future dates right in a Claude API application**

Working out a date many days ahead is a weak spot that Claude Academy's "Building with the Claude API" course identifies in Claude: time-based addition isn't always handled well, particularly that far into the future. An application that needs a dependable future date, for instance to schedule a reminder, should hand the arithmetic to a reliable custom tool, meaning a developer-built capability that Claude can call. The course's reminder project names this tool "add duration to date time."